**Once filtering is done, what training settings does `analyze_scatac` use, and where does the embedding end up?**

In the PeakVI reference of the scvi-tools skill (Anthropic's bio-research plugin), `analyze_scatac` registers the data with the batch key, builds a PeakVI model with `n_latent` latent dimensions, and trains with `max_epochs=200` and early stopping turned on. The latent representation, the model's low-dimensional embedding of each cell, is saved to `adata.obsm["X_PeakVI"]`. The neighbor graph is built from it, followed by UMAP and Leiden clustering:

```python
scvi.model.PEAKVI.setup_anndata(adata, batch_key=batch_key)
model = scvi.model.PEAKVI(adata, n_latent=n_latent)
model.train(max_epochs=200, early_stopping=True)
adata.obsm["X_PeakVI"] = model.get_latent_representation()
sc.pp.neighbors(adata, use_rep="X_PeakVI")
sc.tl.umap(adata)
sc.tl.leiden(adata, resolution=resolution)
```